**Porting a linked billing error handler between Anthropic SDK languages: questions and answers**

These answers cover refusals in Claude Platform OAuth linked billing (beta), where an app bills Claude API requests to a customer's linked Claude organization.

**What stays the same in every language?**
The method does: catch the error class that matches the HTTP status, then read the error code from the caught error.

**What is a `402` called?**
The class is `PaymentRequiredError`. Ruby namespaces it as `Anthropic::Errors::PaymentRequiredError`, Java and PHP call it `PaymentRequiredException`, and C# uses `AnthropicPaymentRequiredException`.

**And a `403`?**
The class is `PermissionDeniedError`, or `Anthropic::Errors::PermissionDeniedError` in Ruby. Java and PHP throw `PermissionDeniedException`. C# departs from the pattern with `AnthropicForbiddenException`.

**Why does the Go version look different?**
Go has a single type, `*anthropic.Error`, for all statuses, so the handler inspects `StatusCode`. In the other languages, each class covers every error with its status.

**Where is the error code?**
Read `error_code`. TypeScript exposes it as `errorCode`, C# as `ErrorCode`, Go as `ErrorCode()`, Java as `errorCode()` and PHP as `getErrorCode()`.

**Can the handler assume every error has a code?**
No. Linked billing's `401` and `503` errors carry none, so on `/v1/messages` they're matched by status and `error.type`. The `/v1/chat/completions` endpoint doesn't send these codes at all.

**What should the `401` branch consider?**
A `401 authentication_error` can come from an access token whose connection has ended. Tokens are tied to the connection that issued them, so a customer who relinked needs the new connection's token. This `401` has the `/v1/messages` form and the `request-id` header on both endpoints.